Medicaid claims and Medicare claims can both be screened by Anthropic's Claude for Healthcare fraud-detection skill. Three kinds of reference material are chosen per line of business: the NCCI coding-edit tables, the state exclusion lists and the state policy text. A payer does not pick each of them separately, because one setting handles the routing. That setting is the flag named `lob`.